**`organization_mcp_servers_disabled` (HTTP 403)**

`organization_mcp_servers_disabled` is an error code of the beta Claude Messages API that comes with HTTP status 403 and appears in `error.details.error_code` of the response body. It means an admin of the organization has turned off MCP (Model Context Protocol) servers in the Console, so the request cannot use `mcp_servers`.